**The `programs` field is missing when I fetch a user profile**

*I'm trying to read a customer's EFS status from the Claude API. My wrapper always sends a `user-profiles-` beta on these calls, and the status comes back empty. Could the beta matter?*

It can. Some betas whose names start with `user-profiles-` leave out the `programs` field (`Programs` in C# and Go). The Enterprise Frontier Safeguards (EFS) status lives inside that field, at `programs.efs`, so a response fetched with one of those betas may not show it.

Retrieve the individual user profile again with no beta that begins with `user-profiles-`, then read `programs.efs`. This is the first step whenever you expected a status and got none, and it also applies to customers who apply to Anthropic directly.